**Q: I see Python SDK samples for Claude that pass `thinking=...` and others that skip it. When is the argument actually needed?**

Thinking, where Claude reasons before answering, is on by default in the Messages API, so a request can get it with no `thinking` field. Where it is off by default, the request must set `thinking` to turn it on. Defaults vary by model.

You also set the field to see the reasoning, since the response leaves out the thinking text by default. This call asks Claude Opus 5.6 for a readable summary, at the same cost:

```python
client = anthropic.Anthropic()

response = client.messages.create(
    model="claude-opus-5-6",
    max_tokens=16000,
    thinking={"type": "adaptive", "display": "summarized"},
    messages=[{"role": "user", "content": "What is 25% off $120?"}],
)
```